**Briefing: Claude in Microsoft 365 Copilot (September 24, 2025)**

**The announcement.** On September 24, 2025, Microsoft announced that Claude models were available in Microsoft 365 Copilot. Anthropic, the company that makes Claude, said this brought Claude to millions of enterprise users through Microsoft's productivity platform.

**Scope at launch.** Claude first appeared in two places: Researcher, Microsoft's reasoning agent, and Copilot Studio, the tool in which users create and customize agents. Enterprise customers could choose Claude Sonnet 4 and Claude Opus 4.1 alongside the existing model options. In Anthropic's words, the choice gave organizations "greater flexibility to select the right AI for their specific business needs."

**Who could use it.** Access was opt-in. Claude in Researcher began rolling out on the day of the announcement through Microsoft's Frontier Program, and it went to Microsoft 365 Copilot licensed customers who opted in. People who wanted to build agents could also opt in through the Frontier Program to try Claude in Copilot Studio.

**Hosting and terms.** The announcement stated two conditions on the Anthropic models offered in Microsoft 365 Copilot. They are hosted outside Microsoft-managed environments, and they are subject to Anthropic's Terms and Conditions.